**Live streams and meeting bots in the Zoom plugin for Claude**

To ingest media from a meeting while it is live, the Zoom plugin for Claude points to its `rtms` skill. For a visible bot that joins as a participant and makes a raw recording, it points to `meeting-sdk/linux`. Neither job belongs to Zoom AI Services Scribe, which works on input that is already a file or storage object. The plugin's Scribe Transcription Pipeline use case explicitly says not to use `scribe` for these two tasks.